**Review comments on a cost-reduction plan for a Claude API migration**

The plan under review moves a Claude-powered app from an older model and prompt to a current model. It proposes four things: keep the model change for last, check the prompt cache once at setup, assume the cache survives because a first-party product reportedly keeps it, and forecast savings from benchmark figures.

**On deferring the model change.** This repository has an eval that scores quality, so the eval-driven search applies: cut cost while quality stays equal or improves. Placing the model last suits teams with no eval, for whom a swap is the riskiest move. Your eval can reveal that a stronger model running at lower effort costs less, so please move the model × effort walk, the comparison of model and effort combinations, near the front.

**On the single cache check.** One check is insufficient. The prompt cache belongs to a particular model, and the walk changes models. Add a cache verification after each step. Otherwise a broken cache may be logged as an expensive model.

**On the product report.** First-party product surfaces are served along a different path than API customers, so their cache experience isn't evidence for this app. Replace the assumption with a probe run against the API.

**On the forecast.** Benchmark numbers about cost levers help you anticipate the shape of the outcome. They aren't this app's result. Re-measure on the eval in this repository and base the savings estimate on that run.